Some failed calls to Claude's Compliance API are worth repeating and others need a fix first. The repeatable group holds 429, once the `retry-after` seconds have passed, and the transient statuses 502, 503, 504 and 529, which take exponential backoff when `x-should-retry` is not `false` (a few cases are exceptions). A 500 sits in between, because `x-should-retry` has to be read before any new attempt. The group that needs a fix holds 400 Bad Request, 401 Unauthorized, 403 Forbidden and 409 Conflict. 404 Not Found is usually left without a retry.